The tax-season-organizer skill in Anthropic's Small Business plugin gives Claude a fixed procedure for a business outside the US. Claude is to say in one line that the quarterly-estimate and 1099 paths are built for US federal tax, stop the US math, and offer `/close-month` for the periods in scope, so the accountant receives a closed-books packet. Two things are forbidden: running a US calculation on a non-US business, and relabeling such a calculation as a generic estimate.